A museum plans to have Claude draft exhibit captions, and its only programmer has an afternoon to show the curators one real reply on screen. She has a console project with the `Anthropic` package installed and wants the smallest C# file that works.

A single non-beta request through Anthropic's C# SDK is enough, and this `Program.cs` compiles as it stands:

```csharp
using System;
using Anthropic;
using Anthropic.Models.Messages;

AnthropicClient client = new();

var message = await client.Messages.Create(new MessageCreateParams
{
    Model = "claude-opus-5-6",
    MaxTokens = 1024,
    Messages = [ new UserMessageParam { Content = "Hello, Claude" } ],
});

Console.WriteLine(message);
```

`AnthropicClient client = new();` finds credentials in the environment, such as `ANTHROPIC_API_KEY`, so no key appears in the file. `MessageCreateParams` carries the model (Claude Opus 5.6), the token limit and the conversation, and `Console.WriteLine(message)` prints the result. Replacing the `Content` string with an exhibit description turns the test into a caption request.